**Q: Is workload identity federation the only way to get Claude Tag into BigQuery? And if there's a simpler option, can it handle Cloud Storage too?**

There's another route for BigQuery: Claude Tag's BigQuery connection, which uses a stored key. It's the alternative to a Google Cloud identity connection, where Claude exchanges a short-lived identity token at a workload identity pool you create and no service account key is stored in Claude. The BigQuery connection is limited to that single Google service, however, so it won't reach Cloud Storage. For other Google APIs, such as `storage.googleapis.com`, set up a Google Cloud identity on the **Federated agent access** page in admin settings.